A cost-cleanup script at a video game studio sweeps through every Amazon S3 bucket in the account and adds a rule that deletes old objects. Soon afterward, the bucket where Anthropic delivers investigation requests about the studio's Claude-powered characters fails a check.

The affected bucket is the Case bucket of Enterprise Frontier Safeguards (beta), which holds Safety Cases (Anthropic's requests to investigate messages) and their Transcripts. Its lifecycle rules must not be edited directly. A bucket fails **Test setup** or a later check when it lacks a required rule, and also when it adds an expiry rule, which is what the script did.

Exclude the Case bucket from scripts that touch lifecycle rules. If the goal is longer retention of Safety Cases, Safety Notices or responses, set `ReviewExpiryDays` (CloudFormation) or `review_expiry_days` (Terraform) when deploying the setup file.